`claude_code` is the `product_surface` product identifier that the Compliance API local session endpoints assign to Claude Code running on the user's machine, whether in the terminal, Claude Desktop, or an IDE extension. Capture is tied to the Compliance API being enabled for the organization and applies while the user is signed in with a Claude Enterprise account. Not returned are sessions authenticated with a Claude Console Developer API key and sessions run through Amazon Bedrock, Claude Models on Google Cloud (Google managed), or Microsoft Foundry.